# Troubleshooting: the site doesn't appear in an MCP App view

**Symptom.** An MCP App in Claude opens its view, one rendered instance of its UI, but the website in the view's `<iframe>` doesn't show.

**Find out what Claude allowed.** In the view's script, once `app.connect()` has resolved, inspect `app.getHostCapabilities()?.sandbox?.csp?.frameDomains`.

**The list is empty or lacks the site's origin.** Review the entries that the server declares in `_meta.ui.csp.frameDomains`:

* `https://editor.example.com/` has a trailing slash and `https://editor.example.com/app` has a path. Claude counts such entries as undeclared while still applying the others. Use `https://editor.example.com`.
* An internationalized host name must appear in its `xn--` form.
* Certain hosts are refused in every form, among them IP addresses, private-network names like `app.internal`, Anthropic's own domains, and wildcards over a shared suffix like `https://*.co.uk`.

In this state the view should display a fallback, such as a button that sends `ui/open-link`.

**The list covers the origin.** Look at the site's own response header. If the site restricts framing, `frame-ancestors` needs both `https://claude.ai` and the connector's sandbox host, which serves the view. Browsers test the directive against each frame above the site, and one missing entry blocks the load. Substitute your own sandbox host here:

```text
Content-Security-Policy: frame-ancestors https://c3d80a4ed901ee05b21755a88273b4a4.claudemcpcontent.com https://claude.ai
```

Keep loading the `<iframe>` in this case, with the fallback on screen.

**The list is missing.** Claude hasn't told the view what it allowed. Handle this like a covered origin by loading the `<iframe>` beside the fallback.